Three questions about lift tickets, typed by hand, are all the testing that a ski resort's guest chatbot got after its developer lowered the effort level on Claude Opus 5.6. The replies looked fine, and she is ready to deploy.

Her bot uses adaptive thinking, in which Claude decides anew on every request whether to reason and how long. Because the amount depends on each input, the effect of a change shows up across a sample of real traffic.

Before the change ships, she takes a sample of actual guest messages and sends the same requests twice through the Messages API: once with the lower effort and once without it. For each response she records `thinking_tokens`, found at `usage.output_tokens_details.thinking_tokens`. Setting the two runs side by side shows what the new setting did, and she can compare latency, output tokens and answer quality on those same requests.